Before tearing down infrastructure, an engineer at a warehouse-robotics firm saves a copy of each bucket's access rules, fearing that teardown will strip them and leave the data unguarded. Next on the list is the Amazon S3 bucket behind the firm's Claude maintenance assistant.

For a customer-held bucket created with the Enterprise Frontier Safeguards (EFS) CloudFormation template, the bucket policy outlives the stack. Its resource is declared this way:

```yaml
RetentionBucketPolicy:
  Type: AWS::S3::BucketPolicy
  DeletionPolicy: RetainExceptOnCreate
  UpdateReplacePolicy: Retain
```

When the stack is deleted, the policy stays in place, along with the bucket, its lifecycle rules and the KMS key. Retained data also stays until the firm deletes it. One consequence matters later: the policy's `NobodyHardDeletesSlabVersions` statement, which blocks permanent version deletes under `slab/`, is still active and must be removed before the bucket can be emptied. Read "Stop using your bucket" in Anthropic's documentation before deleting the stack.